Five architects in a small studio share their Claude add-ons by emailing files around, and nobody is sure who has which copy. They don't want to list these studio-specific tools in a public catalog, and their technical lead, Rafael, already keeps them in version control.

His repository can do the job. In Cowork, a Git repository that contains plugin packages can serve as a marketplace, a place from which plugins are browsed and installed. This lets the studio share plugins without publishing to the public catalog. For a marketplace you add yourself, repositories on GitHub, including GitHub Enterprise, are supported, and public repositories on GitLab and Bitbucket also work. If Rafael's repository is on GitLab or Bitbucket, it needs to be public. Each architect selects **Add marketplace** on the Plugins page under **Customize** and enters the repository's URL.